**Update Bundle Plugins: clearing the list**

Update Bundle Plugins empties a Claude Tag Bundle's plugin list when `plugin_ids` is an empty list. The Claude Tag API is in beta and restricted to Claude Enterprise organizations. In a JSON body, the empty list is `[]`:

```json
{"plugin_ids": []}
```

The Go SDK expresses it as `[]string{}`, the Java SDK as `List.of()`, and the CLI as `--plugin-id '[]'`.